`tools`, on an agent defined with the Anthropic Terraform provider (beta), takes entries in which the tool type serves as the key:

```hcl
{ agent_toolset_20260401 = {} }
```

Here `agent_toolset_20260401` is the type. The format illustrates that the provider's shapes can differ from Claude API request bodies, which is why those bodies shouldn't be copied into HCL, the language of Terraform configuration files.